Requests from a trivia-night question generator currently land in whichever AWS region has spare capacity. Its owner now prefers that they run through the United States, and he asks how much code must change.

Very little, on Amazon Bedrock's `bedrock-runtime` endpoint. The dynamic behavior comes from the `global.` prefix on the model ID. A regional (CRIS) endpoint routes through one geography and is selected by replacing that prefix:

```text
global.anthropic.claude-opus-4-6-v1   (global routing)
us.anthropic.claude-opus-4-6-v1       (US regional routing)
```

The base ID for Claude Opus 4.6 stays untouched. Two conditions apply. The new prefix has to be one the model takes, and the request has to go to an AWS region covered by it, such as `us-west-2` for `us.`. Regional endpoints also cost 10 percent more than global ones on Claude 4.5 and later models outside AWS GovCloud.